**Q: Do I need to remember the exact file name for Claude to find something in Voltn?**

No. The Voltn connector for Claude can find documents in three ways: by name, by full text, or by meaning. The file name is therefore only one route, and a search can also work from the words inside a document or from what the document is about. Date filters are supported as well. The example query in the Claude marketplace listing for Voltn, a European file sharing and collaboration platform, is "the contracts updated last month", which describes a kind of document and a time period without naming any file.